Climbers can already log in to a bouldering gym's training log with their Claude account. The gym's contractor is extending this to people who add the log's connector in Claude, and asks how much of the existing code carries over.

Most of it does. With signing in with Claude, a beta service, the connector's authorization server sends a sign-in request to `auth.claude.com` to ask who the person is, and it builds that request like the regular one. The redirect URI differs: it is the one that points to the authorization server, registered on the OAuth app's **Settings** tab in the Claude Console. The request also must not reuse any value from Claude's request, the incoming one that asks for access to the climber's account. The server sends a new random value as `state`, uses its own `nonce` and code verifier, and leaves `offline_access` out of `scope`.